A server pointed at the `_restored` database is the main thing to avoid when testing a self-hosted Claude Managed Agents backup. That second database exists only to show that the backup loads. A server started on it would run the backup's unfinished turns again, and it would make calls to your inference provider and your MCP servers. Deployments that use the Files API face an added risk, because such a server could delete your stored files.